**Q: If somebody breaks into my email, can they just log in to my Claude account? Is there any extra lock I can add?**

Yes, there is an extra lock: two-step verification by text message. It helps protect your Claude account in exactly that situation, when someone else gets access to your email. Once it's on, you sign in with your email, Google, or Apple as before, and Claude then texts a six-digit code to your phone. You type that code in to confirm it's really you. The feature is offered on the Free, Pro, Max, Ultra, and Team plans, but not to users in an organization on the Enterprise plan or one that requires single sign-on (SSO).